**Briefing: Microsoft's Azure SQL Developer plugin**

Azure SQL Developer is a plugin made by Microsoft and listed in the Claude plugin marketplace. The plugin shares its name with the product that it covers. That product, Azure SQL Developer, is the Azure SQL Database engine running locally in a container. What the plugin supplies is a set of agent skills, which teach an agent how to work with that engine.

**What the skills cover.** The marketplace listing names seven things that the plugin teaches an agent to do:

1. Run the Azure SQL Database engine.
2. Connect to it.
3. Migrate.
4. Scaffold.
5. Build RAG, which stands for retrieval-augmented generation.
6. Wire CI, which stands for continuous integration.
7. Go local-to-cloud.

The list opens with running the engine, which for this product means running it locally in a container, and it closes with the step from local to cloud.

**Which image the agent uses.** A container is started from an image, so the choice of image determines which software runs inside it. The listing is specific on this point: the plugin has the agent work with "the real Private Preview image instead of the SQL Server image." An agent following Microsoft's skills therefore uses the Private Preview image of Azure SQL Developer, and the SQL Server image is the one that the plugin steers it away from.